**Troubleshooting customer persona work in the Claude app**

**Symptom: The result looks plainer or less complete than you asked for.**
Cause: You may be judging it from the in-chat preview, which shows a simplified version of what Claude created. The actual file, whether a Word document, a spreadsheet or an artifact (Claude's interactive output, such as a persona explorer), contains formatting, features and design elements that may not show up there.
Fix: Open the real file and review the complete work. Ask Claude for revisions only after that.

**Symptom: The personas reflect older feedback and miss what customers are saying now.**
Cause: An uploaded file gives Claude a snapshot of your data at one moment, and that snapshot goes stale.
Fix: Add connectors, which let Claude pull data directly from the tools where you keep it. Add Google Drive if customer interviews are stored there, Zendesk if it holds your support tickets, and Intercom if it holds your feedback. The personas then reflect current information, and you no longer export and upload files by hand each time.

**Symptom: You have new interviews, and the new conversation starts from scratch without the earlier research.**
Cause: The work was done in isolated chats, so each conversation begins fresh.
Fix: Use a Project, a persistent workspace in Claude, for work that develops over time. Upload the initial customer research to the Project. When you add new interviews weeks later, Claude still has access to the original data, and the personas evolve from the earlier context.